**Which optional headers can go on a Claude API file deletion**

A request that deletes a file through the Claude API can carry a version value and a workspace ID as headers. Both are strings, and the Delete File endpoint (`DELETE /v1/files/{file_id}`) defines both as optional. The version value, for example `2026-10-21`, goes in the header named `anthropic-version`. The workspace ID goes in the header named `anthropic-workspace-id`. These are separate from the authentication that a call also sends, such as the `Authorization` header in the direct API's curl example.